`--status running` narrows `ant beta:sessions list` to the sessions that haven't finished, which is the check to make before upgrading self-hosted Claude Managed Agents on Kubernetes or Docker Compose. First stop your clients from sending messages. Then, in a second terminal that points to your server, repeat this command until no session is running:

```bash
ant beta:sessions list --status running
```

If a session doesn't finish, interrupt the agent.